**Q: Since I started using an Anthropic profile, `/schedule` and my claude.ai connectors have gone missing in Claude Code. How do I get them back?**

Both features depend on a claude.ai login, and Claude Code doesn't offer such features while an Anthropic profile (a named credential configuration file) or Workload Identity Federation variables provide your credential. Switch back like this:

1. Stop using the profile or federation variables. For a named profile, for instance, unset `ANTHROPIC_PROFILE` and remove it wherever else you set it.
2. Restart Claude Code.
3. Run `/login` and pick your claude.ai account.

Then check `/status`. A `Profile` row that is still there means another profile or set of federation variables remains, so go through the steps again for that one.